**Agent configuration overrides versus session updates**

Agent configuration overrides are values supplied when a Claude Managed Agents session (beta) is created, and they let that session run with a `model`, `system`, or `skills` value other than the agent's. Creation is the only time to set those three for a session. Afterward, the agent's `tools` and `mcp_servers` are the only fields that can still change. In the Ruby SDK, `system` is written `system_`.